While reading a colleague's integration code, a junior developer named Oskar finds a call to a Zoom path that starts with `/im/` and posts messages. He wonders whether it is a typo or a real part of the Zoom Team Chat API.

It is real. The `team-chat.md` endpoint inventory in the Zoom plugin for Claude lists an IM Chat tag with exactly one operation, which sends IM messages:

```
POST /im/users/me/chat/messages   sendimmessages
```

The operation ID `sendimmessages` is written entirely in lowercase, and the path uses `me` where many other Team Chat paths take `{userId}`. It is a separate entry from `sendaChatMessage`, the Chat Messages operation at POST `/chat/users/{userId}/messages`. Like the other Team Chat paths, it follows the base URL `https://api.zoom.us/v2`, and Oskar confirms its scopes on the Zoom API Hub operation page.